Legora has integrated Claude across its entire legal technology stack, and Anthropic's customer story lists three forms that the integration takes. Assistant tools help lawyers quickly find relevant information and draft documents. Tabular review capabilities are used for analyzing structured legal data. Agentic workflows, which are workflows run by AI agents, adapt to different practice areas and case types.